The Elastic Cloud Serverless plugin for Claude lists 21 tools on its marketplace page, and their names fall into two groups. Fourteen tools begin with the prefix `platform_core_`, such as `platform_core_search` and `platform_core_execute_esql`. The other seven begin with `platform_workflows_`, such as `platform_workflows_get_workflow` and `platform_workflows_validate_workflow`. The plugin connects Claude to a user's Elastic Cloud Serverless project.